**I'm generating a typed client for the Claude Skills API and need the operation names for my enum. How many are there, and what are they called?**

There are eight, all rooted at `/v1/skills`, and they split evenly into two groups. Four act on a skill itself: CreateSkill, ListSkills, GetSkill and DeleteSkill. The other four act on the versions that belong to a skill: CreateVersion, ListVersions, GetVersion and DeleteVersion.

Each group therefore has the same four verbs of create, list, get and delete. The version operations are addressed through the parent skill's `skill_id`, so your generated methods for that group need that argument. Your client does need `anthropic-version` and an API key on these calls, but no beta header, because the Skills API is out of beta.